The `cold-start-interview` skill, which sets up the litigation-legal plugin in Anthropic's anthropics/claude-for-legal repository, has strict rules for reporting integration status. It tells Claude to show ✓ only when an MCP tool call actually succeeded. A connector that is configured but untested gets ⚪ plus a one-line how-to for confirming it. Declarations in `.mcp.json` are never enough for a ✓ on their own, because, as the skill puts it, "that misleads users into thinking something is wired up when it isn't."